**A colleague at another company told me to look under "Library" in Claude's Organization settings, but I don't have anything called that. Am I missing a section?**

Probably not; the name varies. On Team and Enterprise plans, the new Organization settings menu sorts pages into five sections: Organization, Spend, People, Products, and Library. That last one carries a different label in some organizations, where it shows up as Plugins or as Libraries. If your menu lists either of those, that is the section your colleague meant. Select its name to show the pages inside. These section names belong to the new menu, which you have if the search box is at the top of the page.